Source quality evaluation, the fifth and final step of the `/fact-check` command in the research agent of Anthropic's claude-agent-sdk-demos repository, has Claude rate its sources on four criteria. Authority is the expertise of a source, and recency is how current it is. Objectivity concerns potential bias. Corroboration asks whether multiple sources agree with one another.